An identifier beginning with `estrg_` names an External Storage, a bucket in the organization's own cloud account, in the Claude API. Callers on Claude Platform on AWS see something different for storage with a `provider_config.type` of `aws`: there the bucket's ARN serves as the ID. Either kind of value tells the beta Update External Storage endpoint which storage to rename, and it is passed as the path parameter `external_storage_id`.